The stakeholder-update skill in Anthropic's product-management plugin tells Claude to keep the updates it writes scannable, using bold for key points and bullets for lists. Executive updates should be under 300 words and should frame everything in terms of outcomes and goals, not activities and tasks. Engineering updates can be longer, but they should still be structured for skimming.